One test in a parking-app support bot's suite exists to prove that options handed to the team's `ask()` helper reach the Claude client. It asserted on `top_k`, which the `anthropic` Python SDK 1.x no longer accepts on `messages.create()`, and a teammate proposes removing the test.

Forwarding is still worth checking, so change what the test asserts. `stop_sequences`, `metadata`, `service_tier` and `max_tokens` all remain Messages parameters in 1.x, unlike `temperature`, `top_p` and `top_k`, and any of them can stand in:

```python
from unittest.mock import MagicMock

def ask(client, **options):
    return client.messages.create(
        model="claude-opus-5-6",
        messages=[{"role": "user", "content": "Hi"}],
        **options,
    )

def test_options_are_forwarded():
    client = MagicMock()
    ask(client, max_tokens=256, stop_sequences=["END"])
    sent = client.messages.create.call_args.kwargs
    assert sent["max_tokens"] == 256
    assert sent["stop_sequences"] == ["END"]
```